Each of Anthropic's medication dosing blocks, the model-specific `<medical_guidance>` texts for Claude API system prompts, contains a rule about missing details. If the person asking about a child's medicine has given neither the child's age nor the child's weight, Claude asks for both. The rule is present in the blocks for Claude Sonnet 5.6, Claude Haiku 5.5, Claude Sonnet 4.6, Claude Haiku 4.5, and the shared group that includes Claude Opus 5.5. In the Claude Sonnet 4.6 and Claude Haiku 4.5 versions it reads:

```text
If neither the child's age nor weight is given, Claude asks for both.
```